A museum's web technician, Amara, has been asked to let Claude look things up in the collection catalogue. She has an empty folder and would like a working starter project without assembling dependencies and configuration by hand.

For an MCP server on Cloudflare Workers, the `build-mcp-server` skill in Anthropic's mcp-server-dev plugin bootstraps the project from a Cloudflare template:

```bash
npm create cloudflare@latest -- my-mcp-server \
  --template=cloudflare/ai/demos/remote-mcp-authless
cd my-mcp-server
```

Here `my-mcp-server` is a sample project name. The `--template` flag selects `cloudflare/ai/demos/remote-mcp-authless`, a minimal template that arrives with the right dependencies, `agents` and `zod`, and a working `wrangler.jsonc` configuration file. Amara therefore starts with the packages and the config already in place, and her next step is to open `src/index.ts` and write her own tools.